**Q: Total newcomer: my call to Claude's beta endpoint in C# succeeded and I'm holding `resp`. What does the loop that reads it look like?**

`resp` is a `BetaMessage`, and its `Content` is an `IReadOnlyList<BetaContentBlock>`. Each element is a discriminated union, meaning a wrapper that holds exactly one of 18 possible block kinds. Iterate over the list and call a `TryPick*` method inside an `if` to narrow the element to the kind you want:

```csharp
foreach (BetaContentBlock block in resp.Content)
{
    if (block.TryPickToolUse(out BetaToolUseBlock? tu))
    {
        string s = tu.Input["name"].GetString()!;
    }
}
```

The body runs only for tool-use blocks, with `tu` holding the concrete type. The Anthropic C# SDK offers the same pattern for the other variants, such as `Text`, `Thinking` and `Compaction`, with types from `Anthropic.Models.Beta.Messages`.